After tidying up dependencies, Noor sees type-check failures at runtime that mention Observable, though she touched no streaming code. She suspects that a library is now installed twice.

That is a known failure in the copilot-kit-ag-ui quickstart from the anthropics/claude-quickstarts repository, which connects a Claude Managed Agent to CopilotKit over the AG-UI protocol. The AG-UI client and the CopilotKit runtime exchange RxJS observables, and two copies of `rxjs` in the dependency tree can break `instanceof` checks.

To prevent this, the project's `package.json` pins one `rxjs` version through `overrides`, so the whole workspace shares a single copy. When `instanceof` errors mentioning Observable appear, the cause is duplicate copies, and the fix is to reinstall from the workspace root so that the pin applies:

```sh
npm install
```